**How to choose the entry for context window size in the Claude beta Messages API**

The beta Messages API reports a per-iteration token breakdown, `BetaIterationsUsage`, in `usage.iterations`. It is an array in which each entry stands for one sampling iteration, with its own input and output token counts and cache statistics. An entry is a `BetaMessageIterationUsage`, `BetaCompactionIterationUsage`, `BetaAdvisorMessageIterationUsage` or `BetaFallbackMessageIterationUsage`, and `type` tells them apart.

1. **Filter for `message` entries.** These are model sampling iterations, such as the turns of a server-side tool use loop. Together they show how tokens accumulate across such loops.

2. **Take the last one.** The context window size is calculated from the last `message` entry. In this snippet, `response` is the parsed JSON response, and it is assumed to contain at least one `message` entry:

```python
iterations = response["usage"]["iterations"]
messages = [e for e in iterations if e["type"] == "message"]
last_message = messages[-1]
```

3. **Read its fields.** A `message` entry has `input_tokens`, `output_tokens`, `cache_creation_input_tokens` and `cache_read_input_tokens`, and the two cache counts default to 0. It also has `cache_creation`, a breakdown of cached tokens by TTL, and `model`. Either of these can be null.

4. **Skip `compaction` entries, even one that comes last.** Such an entry counts the tokens of the compaction operation, the server-side request that summarizes the context being closed. It does not measure the closed context, and closing about 200k tokens can show up as only a few thousand.

A `compaction` entry does imply a lower bound when an input-token trigger is in effect, which is the default, at 150,000 tokens unless configured otherwise. The closed context had reached at least that threshold and may have passed it by the final iteration's output and tool results.